Follow-up turns need care once a thinking summary has been streamed from the Claude API. The message used to carry the conversation forward should retain the thinking block's signature, which is the last thing to come in as that block streams. Rather than piecing the message together from the printed summary and answer, assemble it with the SDK's helper for building the final message, since that keeps the signature.